Moving an agent's tool execution into a self-hosted sandbox does not bring HIPAA eligibility. An always-on `ant` CLI worker and a webhook-triggered Python, TypeScript or Go SDK worker are both self-hosted workers, meaning processes that pick up queued sessions and run their tool calls. Such workers are a sub-feature of Claude Managed Agents (beta, on the Claude API and Claude Platform on AWS), and the "Not eligible" HIPAA status of Managed Agents extends to every one of its sub-features.